**Troubleshooting: prefilled requests on Claude Opus 4.5 and other Claude 4.5 and earlier models**

These entries cover Claude Messages API requests that end with a prefill, an `assistant` message in the final position of `messages`. They apply to Claude 4.5 and earlier models that aren't retired on your platform. Other models reject every prefill with a 400 error.

**First step for a 400 error.** Read the error's `message`. For both rejections below, it states the cause.

**Symptom: a 400 error, and the prefill looks harmless.** Check the end of the string. Trailing whitespace is rejected.

```python
{"role": "assistant", "content": "The answer is "}   # 400 error
{"role": "assistant", "content": "The answer is ("}  # accepted
```

**Symptom: a 400 error after adding a JSON schema.** Setting `output_config.format` turns on structured outputs, and these models refuse that setting together with a prefill. If schema-following JSON is the goal, drop the prefill, end `messages` with a `user` message, and keep structured outputs, which make the response follow the schema.

**Symptom: the request succeeds, but there is no `thinking` block.** See whether the request sets `thinking.type` to `enabled` while also holding a prefill. The API raises no error for that pairing. It handles the request as though extended thinking were off, which is why the block is missing.

**Planning note.** Claude Opus 4.5 is deprecated on Anthropic-operated platforms, Claude Sonnet 4.5 is retired on them, and the recommended replacements for both don't accept a prefill.